A developer whose product already has a web dashboard or editor can show it in Claude by loading the site in an `<iframe>` within an MCP App, the interactive UI served by the developer's MCP server. Claude calls this capability embedded websites. Whether it works depends on the connector: a remote server must back it, a directory connector must hold a Verified listing, and with a custom connector only some organizations have access.